Letting Claude keep working and check in only when something needs a closer look is optional, and the user has to turn it on. Without that change, the default applies and Claude requests approval before it takes an action. Anthropic stated that the user retains the final say. The company described these check-in choices on September 16, 2026 as part of the unified Claude experience that combined chat with Claude Cowork.